# The certificate files of the self-hosted Agent Proxy

The self-hosted Agent Proxy is a public beta component for Claude Code's self-hosted environments. It runs on its own Linux VM, and sessions on your runners reach allowed hosts through it. The proxy depends on two certificate authorities (CAs), called the interception CA and the serving CA. Both must be freshly created and used by the proxy alone. A corporate root or intermediate CA is not suitable for either role.

A bash script, saved as a file and run as root with `bash`, produces both CAs along with the certificate for the proxy's listener. Before running it you set `PROXY_SAN` to the address runners connect to, written as `DNS:<host>` or `IP:<address>`. All three certificates last five years (1825 days). The script finishes by installing its output, with `DEST=/etc/agent-proxy` and `OWNER=agent-proxy`:

```bash
install -m 644 interception-ca.crt serving-ca.crt "$DEST"
install -m 600 -o "$OWNER" -g "$GROUP" tls.key interception-ca.pem "$DEST"
install -m 644 tls.crt "$DEST"
```

A final `OK` means the listener certificate verified and the files are in place.

| File in `/etc/agent-proxy` | Mode | Variable in the systemd unit |
| :- | :- | :- |
| `interception-ca.pem` (CA key plus certificate) | 600 | `SELF_HOSTED_AGENT_PROXY_CA_FILE` |
| `tls.key` | 600 | `SELF_HOSTED_AGENT_PROXY_TLS_KEY_FILE` |
| `tls.crt` | 644 | `SELF_HOSTED_AGENT_PROXY_TLS_CERT_FILE` |
| `interception-ca.crt` | 644 | none |
| `serving-ca.crt` | 644 | none |

The unit names one more file that the script does not make: `SELF_HOSTED_AGENT_PROXY_KEY_FILE=/etc/agent-proxy/agent-proxy-key`, which holds the Agent Proxy key issued on claude.ai.

The two mode 600 files belong to the `agent-proxy` account and never leave the VM. Any file you do copy elsewhere must be free of the text `PRIVATE KEY`.